An existing Model Context Protocol (MCP) tool whose name is too long or contains disallowed characters does not conform to the standardized name format, and the change is not backwards compatible for it. The recommended softening is to keep the old name working as an alias, with a deprecation warning, for at least one major version. This SHOULD-level guidance comes from SEP-986, the proposal created on 2025-07-16; the current specification and changelog cover anything changed after finalization.